Anthropic's retirement notice for a publicly released Claude model is at least 60 days. The notice reaches developers in two ways. Anthropic announces the retirement on its model deprecations page before the model retires, and it also emails customers who have active deployments of that model on the Claude API. After retirement the model is no longer available, and requests to it fail.